While browsing a shared Redis instance, an operations engineer named Dmitri finds unfamiliar keys ending in `__subkeys` and `__sessions`. A developer tells him they come from the reference `RedisSessionStore` in the Claude Agent SDK for Python, an unpackaged example adapter, not maintained as production code, that mirrors agent session transcripts to Redis.

The adapter writes four kinds of key:

```
{prefix}:{project_key}:{session_id}             list
{prefix}:{project_key}:{session_id}:{subpath}   list
{prefix}:{project_key}:{session_id}:__subkeys   set
{prefix}:{project_key}:__sessions               zset
```

The first list holds main transcript entries, each one JSON. The second holds subagent transcript entries. The set records the subpaths under a session, and the zset (sorted set) maps each session_id to its mtime in milliseconds.

Because `:` separates the key parts, any `project_key` or `session_id` derived outside the SDK must not contain it, or collisions would mix data across keys. The SDK's own `project_key_for_directory()` and UUID session IDs are already safe.